**My system prompt mentions `$TICKET_ID`, and the shell ate it when I used `<<YAML` with `ant`. How do I keep the text literal?**

Put quotes around the heredoc delimiter. Writing `<<'YAML'` disables variable expansion inside the body, so the `ant` CLI receives the document on stdin as you typed it. A heredoc is a convenient way to pass multiline YAML, and `system: |` holds the multiline prompt:

```bash
ant beta:agents create <<'YAML'
name: Support Agent
model: claude-opus-5-6
system: |
  You answer support questions.
  Leave the placeholder $TICKET_ID unchanged.
tools:
  - type: agent_toolset_20260401
YAML
```

Any flags you add to the command are merged with these fields and take precedence over them. Agents are a beta resource, and `beta:` commands send the `anthropic-beta` header automatically.